At quarter end, a portfolio operations manager needs to show how each holding moved from its starting to its ending quantity and which lines fail to tie. The TRES Finance Asset Roll Forward report (`ASSET_ROLL_FORWARD`) marks each row of its `raw_data` tab True or False in the Safety Check column. False means:

```
Opening + Inflows - Outflows - Fees != Closing
```

The playbook of `tres-report-analyzer`, a skill in the TRES Finance plugin for Claude Code, tells Claude to count True versus False and report total rows, the pass rate, and each failing row with its asset, wallet and gap amount. It also asks for the top 5 assets by absolute inflow volume, the top 5 by absolute outflow volume, any rows where Internal Transfers (T) is significant, and the total internal transfer volume.